**Q: I'm new to admin work on Claude Enterprise. There's a "Chat and Cowork unified" page in our analytics dashboard, but I don't think anyone switched that feature on. Why is it there?**

The page appears for every organization that can turn on the new unified Claude experience, whether or not it's on yet, so its presence doesn't tell you that the feature is enabled. Chat and Cowork unified is the admin name for that experience, which joins chat and Cowork in a single conversation on Enterprise plans. Admins who can view analytics find the page under Apps, and it shows daily active users. After you do turn the experience on, allow some time before checking, since new activity can take up to two days to show up.